**Checking that a slash command's @ references behave**

A Claude Code slash command that pulls in files with the @ syntax needs to do more than read one ordinary file. It should also cope with a path that does not exist, deal appropriately with a very large file, and work when more than one file is referenced. The command-development skill of the plugin-dev plugin groups these checks, along with confirming that contents load at all, under Level 5 in its testing-strategies reference and names the level File Reference Testing.